**Agent updates and new sessions on Amazon Bedrock**

An agent update in Claude Managed Agents on Amazon Bedrock (beta) doesn't reach every new session. Two kinds miss it: sessions that name an older agent version, and sessions that override the agent's tools. This matters for a switch to the `always_ask` permission policy, written `{"type": "always_ask"}`, which makes each tool call wait for approval. After such an update, check how your application starts new sessions and look for either pattern.